**Our agent truncates big tool outputs and recompresses screenshots after a few turns. We've done that for ages. Is it a problem on Claude Sonnet 5.6?**

Yes. Claude Sonnet 5.6 is a model with preserved thinking, where thinking stays valid only if the content before it is sent back unchanged. When your code clears, shortens, or re-encodes something it already sent, the thinking after that point becomes invalid. The request then fails the Claude API's prefix check and can get a 400 error.

Move the work earlier: shorten a tool result or downscale an image before its first send, then keep sending that same version. For clearing old tool results later in the conversation, use context editing (beta) in place of your own edits.